An analyst preparing a vendor comparison for her company's security budget wants one named example of a business that got measurable results from using an AI model against security threats. General claims about faster defense will not satisfy her finance team. Anthropic's cybersecurity solutions page features a customer story with a specific figure: "Cogent resolves security threats 97% faster with Claude." The company is Cogent, the measure is how quickly security threats are resolved, and the reported improvement is 97%. The headline names Claude without a model version, and the page links to the full story. When the analyst cites the number, she should attribute it to the customer story that Anthropic publishes, since that is where the claim appears.